**How to order Zoom Video SDK calls and render video**

Developers frequently call Zoom Video SDK APIs out of order, and the video-sdk reference in the Zoom plugin (`partner-built/zoom-plugin` in Anthropic's knowledge-work-plugins repository) names this lifecycle mistake a very common bug. The order it requires has five steps, with arguments shown as `...`:

```js
client = ZoomVideo.createClient()
await client.init(...)
await client.join(...)
stream = client.getMediaStream()   // only after join
await stream.startVideo()          // or: await stream.startAudio()
```

**Create and initialize.** `ZoomVideo.createClient()` returns the client, and `client.init(...)` is awaited before anything else happens.

**Join, then fetch the stream.** The placement of the fourth line matters. `client.getMediaStream()` belongs after `await client.join(...)` and is not to be called earlier.

**Start media on the stream.** `startVideo()` and `startAudio()` are methods of the stream that `getMediaStream()` returns, so they come last, and each is awaited.

**Render from events.** Two questions come up often about display: "Why is remote video not showing?" and "How do I render self-view / peer video?" The plugin's answer pattern for both is event-driven rendering, which means the app listens for events such as `user-added` and `peer-video-state-change` and renders in response to them. For the rendering calls themselves, the reference prefers `attachVideo()` and `detachVideo()` where they are supported, which it marks as Web.